The PHI condition on Enterprise Frontier Safeguards (EFS) decides what accepting the terms achieves on Claude Platform. Acceptance grants EFS access only to an organization that doesn't process protected health information (PHI). A Business Associate Agreement (BAA) with Anthropic leaves the condition in force. The BAA matters on two other platforms as well: a company that has one can't currently get EFS on Amazon Bedrock or on Claude Models on Google Cloud (Google managed). Companies planning to offer EFS to their customers, which is in beta, are subject to these limits.